`gcloud kms keys update` with the `--update-labels` flag adds the Anthropic organization label to an existing Google Cloud KMS key, which Claude's customer-managed encryption keys (CMEK) feature needs for verification. Labels already on the key are kept. Replace `<ORGANIZATION_UUID>` with your lowercase Anthropic organization ID, and take the remaining values from the key's full resource name.

```bash
gcloud kms keys update <your-key-name> \
  --project=<your-project-id> \
  --location=<region> \
  --keyring=<your-keyring-name> \
  --update-labels=anthropic-org-<ORGANIZATION_UUID>=true
```